A game studio's backend developer wants the load balancer to see a list of server regions and a datacenter name buried inside a settings object. He marks both for exposure as headers, and the tool definition is refused.

He used `x-mcp-header`, the Model Context Protocol (MCP) annotation from SEP-2243 (created 2026-02-04, Final) that mirrors a tool parameter into an `Mcp-Param-{Name}` header on the Streamable HTTP transport. A server MUST reject a tool definition that places it on a property with `"type": "array"`, `"type": "object"` or `"type": "null"`, or on a nested property inside an object. His list is an array and his datacenter name is nested, so both break the restriction. He can move the datacenter name out of the object into its own string parameter and annotate that instead. SEP-2243 documents the accepted design; the current MCP specification governs today's requirements.